**gRPC and WebSockets through the self-hosted Agent Proxy**

The self-hosted Agent Proxy (public beta) forwards requests from Claude Code sessions in a self-hosted environment, but two protocols are limited. WebSockets to hosts other than the Anthropic API fail through the proxy. gRPC clients fail as well, for example some Google Cloud client libraries and Claude Code's `grpc` telemetry export. Where a library offers a REST transport, use it in place of gRPC.